Tomás estimated two days to let Claude answer questions about his team's GitHub data. He wrote `get_repos`, then `search_issues`, and soon had eight tools on his server, each with its own schema (the tool's definition) and function (the code that runs). Users kept asking about things he had not covered yet.

His experience is the problem that Model Context Protocol (MCP) addresses. GitHub has massive functionality, including repositories, pull requests, issues, projects and much more. Without MCP, covering it takes a very large number of tool schemas and functions, and the developer has to write, test and maintain all of that integration code, which remains an ongoing maintenance burden. With MCP, Tomás connects his server to an MCP Server for GitHub, which handles those tools in place of his hand-written set.